Research preview MCP tunnels in claude.ai need an extra step before a connect token replacement: read about upgrading from research preview first. Any one of three signs on the tunnel's page identifies such a tunnel. The page carries a **Beta** badge, it shows **Beta token**, or it has no **Connect tokens** section. If the token has leaked, the leaked-credential response applies instead, even on a research preview tunnel.